`tunnel-ca` and `tunnel-tls` are the certificate Secrets that `values.yaml` can point to in a Kubernetes install of a Claude Enterprise MCP tunnel: `caSecret: tunnel-ca` for **Your own CA**, and `serverCertSecret: tunnel-tls` for **Your own server certificate**. Neither may be deleted while `values.yaml` names it. The `tunnel-connect` Secret has to stay too. Alongside `values.yaml`, note the chart version and digest you installed, because every later change to the install requires both.